A finance analyst, Lucia, is building a dashboard that shows the spending caps on her company's Claude apps gateway. The only credential anyone has offered her is the one the deployment pipeline uses, which could also delete those caps if her script had a bug.

The gateway administrator can give her a read-only credential instead. In the `admin` block of `gateway.yaml`, `read_keys` is an optional array of `{id, key}` entries, and the dashboard sends its key in the `x-api-key` header.

```yaml
admin:
  read_keys:
    - { id: reporting, key: "${GATEWAY_ADMIN_READ_KEY}" }
```

A read key reaches every `GET` admin endpoint. That covers listing caps, fetching one cap by ID, and reading `/effective` and `/audit`. Setting and deleting limits belongs to keys in the separate `write_keys` array. The `id`, here `reporting`, must not repeat an `id` used in either array.